**I'm making a spreadsheet Skill for Claude and staring at a blank `description` line. Got a model to copy from?**

Anthropic's example for an Excel Analysis Agent Skill is a close match:

```yaml
description: Analyze Excel spreadsheets, create pivot tables, generate charts. Use when analyzing Excel files, spreadsheets, tabular data, or .xlsx files.
```

The line has two halves. The first states capabilities: analyzing spreadsheets, building pivot tables and producing charts. The second, starting at "Use when", supplies the trigger terms, which are Excel files, spreadsheets, tabular data and the `.xlsx` file extension. Claude uses the description to select among the available Skills, so both halves are needed. Adjust the capabilities to what your own Skill really does, and keep the field within its 1,024-character maximum.